**Q: Colors, fonts, labels: what are the chart styling rules in the initiating-coverage template?**

The chart style guidelines in `report-template.md`, the report template of the initiating-coverage skill in Anthropic's anthropics/financial-services repository, ask for one consistent color scheme throughout the equity research report. You pick 3-5 brand colors and keep using them. Fonts should be professional, with Arial and Calibri named as examples and similar fonts also allowed. Every chart needs clear labels and legends, and each one carries a source citation at the bottom. The template's own sample figures show the form of that citation line, for example:

```
Source: Company data, [Firm Name] estimates.
```